**Q: How do I tell whether a Bedrock setup wizard timeout is Claude Code's fault or something on my machine?**

Make an AWS call without Claude Code. In the same shell, run:

```bash
aws sts get-caller-identity
```

If this command also hangs, the stall is outside Claude Code. It sits in your network, your proxy, or the credential helper in your AWS profile, and you should fix that first.

Also finish any interactive sign-in before you open Claude Code's Bedrock setup wizard, since a credential helper waiting for input you can't see is a common cause of the timeout. For an SSO profile named `myprofile`, that means running this beforehand:

```bash
aws sso login --profile myprofile
```